When one configuration file holds model names for several clouds, only one entry for the verification-gated Claude Mythos 5 needs a prefix. The Claude API, Microsoft Foundry and both variants of Claude Models on Google Cloud (Google managed and Anthropic managed) can share the plain string `claude-mythos-5`. The Amazon Bedrock entry puts `anthropic.` in front of it, giving `anthropic.claude-mythos-5`.